**Frontmatter and `name` problems in subagent files**

Frontmatter is the YAML portion of a filesystem-based subagent file in Claude Code, and `name` identifies the agent. Either one can keep a definition in `.claude/agents/` or `~/.claude/agents/` from ever appearing: the frontmatter may be invalid, or the `name` may duplicate another. Review the file's YAML for errors, and look at whether an existing agent already uses that `name`.